**`budget_tokens` limits on older Claude models**

`budget_tokens` sets the thinking budget when an older Claude model uses extended thinking through `thinking: {type: "enabled", budget_tokens: N}`. Two limits bound `N` in the Claude API: it must be at least 1024, and it must be less than `max_tokens`. The parameter is deprecated on Opus 4.6 and Sonnet 4.6, and returns a 400 on Fable / Mythos 5/5.1/5.2, Opus 4.7+, Sonnet 5+ and Claude Haiku 5.5. TypeScript SDK request fields for an older model:

```typescript
max_tokens: 16000,
thinking: { type: "enabled", budget_tokens: 1024 },
```